Testers of a deployment wizard, built by an operations engineer as a Claude Code slash command, report that they lose track of what is happening. The command asks one thing after another through AskUserQuestion, the tool for multiple-choice prompts, and nobody knows why a topic changed or how much remains.

The command-development skill, part of the plugin-dev plugin in anthropics/claude-plugins-official, has a troubleshooting entry for a flow that feels confusing. It recommends four fixes: reduce the number of questions, group related questions, add explanation between stages, and show progress through the workflow.

The engineer drops questions that the command does not need and places related ones together, which the tool supports because it can ask 1-4 questions per call. She then adds a short explanation before each stage and states where the user is in the workflow.